A newly appointed admin at a property management company has been asked to make the maintenance-ticket app available in Claude for staff without individual sign-ins. She needs the click path.

Enterprise-managed auth, on Claude's Team and Enterprise plans, authorizes a connector once for the organization. To set it up:

1. Go to Organization settings > Connectors and select the connector.
2. On the Configuration tab, click "Set up" next to Managed authorization.
3. On the Connect step, choose an Identity source: IdP-managed (generally available, through the identity provider) or Claude-issued (beta).
4. On the Roles step, select who gets the connector automatically.
5. On the Scopes step, choose which permissions Claude can request when members connect.
6. Click "Save & turn on."

Members of the selected roles get the connector the first time they log in.